A company that sells a contract-drafting tool to law firms wants its own staff, and no Anthropic team, to look at whatever safety monitoring turns up in its customers' traffic. Anthropic has approved the company to offer Enterprise Frontier Safeguards (EFS) on Claude Platform, and an Organization Admin asks which switch changes the reviewer.

The switch is EFS itself, set per workspace. Anthropic Human Review is the process in which an Anthropic team examines what safety monitoring finds, and enabling EFS on a workspace turns that review off. This holds whether the workspace is created with EFS on or already exists and gets EFS later. The admin can confirm the result in the Claude Console: on the Workspaces page, the workspace's side panel should show **Case review by** as **My organization** or **My organization (approved user profiles only)**.